A solutions engineer at a lender has been asked to write a one-page inventory of what a property data connection for Claude contains. She needs a count and a tidy way to sort it. Cotality's MCP server, in its Claude marketplace listing, shows 21 tools, and each tool name begins with one of six prefixes, the short label before the hyphen.

The `at-` prefix has three tools, `clip-` has two, `hazard-` has nine, `pd-` has one, `pr-` has five and `pv-` has one. Those counts add up to 21. Sorting by prefix gives her natural headings: `hazard-` is the largest group and includes names such as `hazard-get_flood_risk`, while `pd-get_property_characteristics` and `pv-get_property_value` each stand alone under their prefixes.